Which Claude Code capabilities stop working when storage of prompts is turned off? A team lead on a warehouse-robotics project needs that list before rollout, and her developers use Claude Code through Claude Enterprise.

The Claude Code ZDR documentation at code.claude.com/docs/en/zero-data-retention is written for her case. It gives full details on ZDR for Claude Code on Claude Enterprise, including the disabled features and how to request enablement. ZDR stands for zero data retention: prompts and responses are not stored at rest after the response returns, other than to comply with law or combat misuse.

She should not forward the link as guidance to a contractor who runs Claude Code with pay-as-you-go API keys from a Commercial organization. The page applies to Claude Enterprise organizations only. It does not describe the Legacy ZDR arrangement for the Claude API, which is what covers such keys when the organization has one.